**What does a Haiku sub-agent's extraction from an earnings PDF actually look like? JSON?**

Not in the sample output of the Claude Cookbook recipe "Using Haiku as a sub-agent" (published March 13, 2024). There, Claude Haiku 5.5 acts as a sub-agent, a model call that extracts information from one quarterly PDF before Claude Opus 5.5 writes the final answer, and it returns a Markdown report with numbered sections. These include:

1. Document Identification
2. Total Net Sales for the Quarter
3. Net Sales by Category
4. Net Sales by Reportable Segment
5. Key Contributors to Changes in Net Sales

In the report for Apple's Q1 FY2023, the first section gives the document type, the fiscal quarter and the period-end date of December 31, 2022.